**Q: I'm going through the Craft plugin's tools for Claude, and I assumed the block tools stop at get, add, update and delete. Is that the full set?**

No, there are two more. On its Claude Marketplace listing, the Craft plugin shows six tools whose names begin with `blocks_`. Four are the ones you expected: `blocks_get`, `blocks_add`, `blocks_update` and `blocks_delete`. The other two are `blocks_move` and `blocks_revert`, and `blocks_revert` is the only one of the plugin's 24 tools with revert in its name. The listing also includes a separately named tool, `markdown_add`, which appears among the block tools between `blocks_add` and `blocks_update`.